A sales assistant lets a rep connect a CRM's MCP server halfway through a conversation. The developer wants that server's tools to join the chat without touching `tools`, and wants the tool list to stay the same on later turns.

Two Claude API beta headers work together here. `inline-tools-2026-09-15` allows tools to be defined in a mid-conversation system message, through a `tool_addition` block. Adding the MCP connector's `mcp-client-2026-09-15` header lets that definition be an MCP toolset. The block carries it in this shape:

```
tool: {"type": "tool_definition", "definition": {...}}
```

The response then records each server's fetched tool list in an `mcp_tool_listing` block. Sending that block back pins the list. So the sales assistant sends both headers, puts the CRM's MCP toolset in as the definition, and returns the `mcp_tool_listing` block on later requests to hold the tools fixed.